**Q: I thought only Opus models could run the SDK browser toolset. We're on the first-party Claude API and would like to try Haiku or Sonnet. Possible?**

Yes, Opus is only one of five model families covered. On the Claude API, the browser and computer use toolsets in the Python and TypeScript SDKs work with 14 models, in beta, through the Messages API:

- **Haiku:** Claude Haiku 5.5
- **Sonnet:** Claude Sonnet 5.6, Claude Sonnet 5.5, Claude Sonnet 5
- **Opus:** Claude Opus 5.6, Claude Opus 5.5, Claude Opus 5, Claude Opus 4.8
- **Fable:** Claude Fable 5.2, Claude Fable 5.1, Claude Fable 5
- **Mythos:** Claude Mythos 5.2, Claude Mythos 5.1, Claude Mythos 5

For your test, set `model` to `claude-haiku-5-5` or `claude-sonnet-5-6`.